**My error handler treats every `session.error` with exhausted retries as "turn stopped, scripts still alive." Safe assumption?**

Not in every case. Claude Managed Agents (beta) uses the term `exhausted` error for a `session.error` event whose `retry_status` has the type `exhausted`. The field is `retryStatus` in Java and PHP and `RetryStatus` in C# and Go. In a session with async tools, some of these errors are stops, but others aren't: at those, the server ends the thread's scripts and closes their calls. One example is an `exhausted` error that occurs because the thread isn't allowed to run or to use its model. Your handler should therefore allow for closed calls, which appear as results with `is_error` set to `true`.